**A premium model for senior editors only**

A board game publisher wants its model gateway to let senior editors use one model and send everyone else to another, based on who is calling. Its rulebook-editing agent runs on a self-hosted Claude Managed Agents server with `supplier: azure`, and the gateway developer finds no editor's name in the Microsoft Entra ID tokens that arrive.

That is how the `azure` credential supplier works. Its token is issued to the server's own Azure identity, which is set up the same way as for Entra ID under Microsoft Foundry. The token names that identity and never a person.

A gateway that must know which person is calling needs `supplier: oauth_exchange`. Under that supplier, the server calls an HTTP callback that the publisher builds and passes a `principal`, the caller that created the session. The callback can then sign an assertion for that editor, which the server exchanges for an access token.